# Troubleshooting: PR Steward started, or didn't start, when you expected otherwise

PR Steward works on pull requests by pushing commits for review feedback and attempting fixes for failing checks and merge conflicts. The settings below are at **Organization settings > Claude Ship** in your Claude organization.

**It started in a Manual repository and nobody asked.** Check whether the author selected **Act on its own**. With that selection, PR Steward starts on the developer's pull requests even where the repository is set to **Manual (@claude steward)**.

**It started for an excluded author.** **Excluded users**, under the **Steward** switch, holds the GitHub usernames to skip. If the author renamed their GitHub account, add the new username there. Until then, PR Steward can start on their pull requests.

**It ignores someone listed under Runs for.** A renamed account has the opposite effect here: PR Steward doesn't start for that person until the new username is added to **Runs for**.

**An older pull request was untouched after the switch to On.** **On** reacts when an eligible pull request is opened, reopened, or marked ready for review. For an open one that it hasn't started on before, it waits for the next push. For automatic starts on drafts, use **On (including drafts)**.

**Nothing happens on a `renovate[bot]` or `dependabot[bot]` pull request.** Confirm that the repository is on github.com and lists the bot in `.claude/skills/steward/SKILL.md`. Branch rules, turning on PR Steward, and adding the repository all come before listing the bot. With **On** or **On (including drafts)**, PR Steward starts on a listed bot's pull request only after a check fails or when someone asks, so passing checks with no request produce no start.